# Glossary: thread terms in Claude Managed Agents multiagent sessions

These entries apply to Claude Managed Agents (beta, header `managed-agents-2026-04-01`), where a coordinator agent can delegate work to other agents inside one session.

**Thread.** A context-isolated event stream in which one agent works. The API represents it as a `SessionThread`.

**Primary thread.** The session-level event stream itself. It is not hidden from the thread list: it shows up there with the others, and a null `parent_thread_id` identifies it.

**Thread status.** One of four values: `running`, `idle`, `rescheduling` or `terminated`.

**Session status.** An aggregate of the thread statuses. A single `running` thread is enough to make `session.status` read `running`.

**`workflow_run_id`.** A thread field that is null unless the thread belongs to a dynamic workflow run, the mechanism an agent starts for work with many pieces.

**`stats` and `usage`.** Optional thread fields. They sit beside `id`, `status`, `agent`, `parent_thread_id`, `workflow_run_id` and `archived_at`, but a given thread may not carry them.

**Resolved snapshot.** The usual shape of a thread's `agent` field: `id`, `name`, `model`, `system`, `tools`, `skills`, `mcp_servers` and `version`, taken from the agent's config.

**Advisor form.** The two-field `agent` value on an advisor thread, which serves a consultation that an agent makes mid-turn: `{"type": "advisor", "model": ...}`.

**`inline` form.** The `agent` value for an agent that a workflow or the coordinator defines. It starts from the session agent's config, drops `id`, `version` and `multiagent`, and has a `name`, `description` and `system` of its own.